**Q: Long responses get cut off in our Claude Code telemetry. Can I just crank the limit up?**

Only if your backend accepts larger values. `CLAUDE_CODE_OTEL_CONTENT_MAX_LENGTH` sets the content limit, the maximum length of content-bearing attributes such as model responses, tool content, system prompts and raw API bodies. It is measured in UTF-16 code units, and the truncation marker counts toward it. The default is 61440, or 60 KB, which is sized for backends that cap attribute values at 64 KB.

```bash
export CLAUDE_CODE_OTEL_CONTENT_MAX_LENGTH=262144
```

The setting works in the other direction as well: lowering it cuts telemetry volume.